Tomás manages a small catering company whose team keeps everything in Notion. He wants results from Anthropic's Small Business plugin in the format his staff already use.

The last of the seven interview questions in the `smb-onboard` skill's onboarding checklist is output format. It runs Step 4 of the `brand-style` skill, a six-way multiple choice: visual artifacts (the default), Word docs, markdown, Notion pages, Canva Docs, or best for the skill. The answer is stored verbatim as one of these values:

```
visual artifacts
docx
md
notion
canva
best for skill
```

Tomás picks Notion pages, so his answer is saved as `notion`. An owner who chose Word docs would have `docx` stored, and markdown would be `md`.